The `file.upload.*` attributes on `agent.query`, the root span of each Office agent turn, summarize that turn's attachments for a custom OpenTelemetry collector. `file.upload.count` is the number of files attached and `file.upload.total_bytes` is the total bytes uploaded. `file.upload.image_count`, `file.upload.document_count` and `file.upload.other_count` break the attachments down by kind. They are populated only when the user signs in with a Claude account and are absent on Amazon Bedrock, Google Vertex AI and gateway deployments.